Exporting spreadsheets and switching between dashboards are two steps that Fundraise Up says an organization can skip when its fundraising data is linked to an AI assistant. With that link in place, Fundraise Up claims, users can look through results, learn about their donors and notice opportunities inside the conversation. The Claude marketplace plugin that makes the link is Fundraise Up for Organizations.